A developer is testing a Claude-powered agent that cleans spreadsheets by running code in a container. For convenience she mounted the whole test folder, which includes the expected cleaned files and the scoring rubric.

That setup fails a requirement of the `/claude-api hillclimb` workflow in Claude's `claude-api` skill, which improves an app against a fixed eval. Ground truth, meaning reference answers, rubrics and expected outputs, belongs only in the grader, the part that scores results. It must be unreachable from the context of the model under test. That excludes the system prompt, any tool result the model can read, any file its code-execution or bash tool can open, and any fixture its container mounts. She moves the expected files and rubric out of the mounted folder, leaves the input spreadsheets in place, and checks the other routes too.